# Glossary: background execution terms in Claude Managed Agents

**Dynamic workflows.** A beta capability that Claude Managed Agents gained on October 9, 2026. It targets work with many pieces, and reviewing hundreds of documents was the example given at release. Requests need the `managed-agents-2026-04-01` beta header.

**Workflow.** A program that runs many agents in phases and combines their results. With dynamic workflows, the agent writes this program itself.

**Workflow run.** One execution of a workflow. The server carries it out in the background, and a client follows it through `workflow_run.*` events on the session's event stream. The agent's system prompt is the place to say when a run should start.

**`multiagent`.** The agent field that turns dynamic workflows on when it holds this value:

```json
{"type": "multiagent_20261001", "workflows": {"type": "enabled"}}
```

**Scheduled deployments.** A separate Claude Managed Agents feature, which became available on Claude Platform on AWS on October 14, 2026.

**`limited` networking.** A networking mode for a cloud environment in which `allowed_hosts` names the hosts open to the sandbox. From October 7, 2026, that list also applied to the `web_search` and `web_fetch` tools.

**`unrestricted` networking.** A mode that does not limit `web_search` or `web_fetch`. The October 7 extension of `allowed_hosts` did not cover it.

**Self-hosted environment.** An environment type that the October 7 change also left out. A self-hosted environment does not limit the two web tools, so only cloud environments with `limited` networking filter them by `allowed_hosts`.